**Claude Code in the Discover and Design stages**

Claude Code, Anthropic's coding agent, assists with the first two of five software development lifecycle stages, Discover and Design, before implementation starts. During Discover, it helps a developer explore a codebase and its history, search documentation, and onboard and learn. During Design, it helps plan the project, develop tech specs (technical specifications), and define the architecture. The three stages that follow are Build, Deploy, and Support and scale, where Claude Code also helps.